**How to organize a checkpoint archive when a parent organization has several children**

A checkpoint is the short signed statement that commits to every entry in an Access Transparency transparency log. The log is a beta feature of Claude Platform, read through the Compliance API, and its endpoints and response shapes can change during the beta. Archived checkpoints let you prove later that a log only grew. For a parent organization, the archive needs one branch per child.

1. **Partition storage by child.** Every child organization has a separate log whose origin is `axt.anthropic.com/<organization UUID>`, so two children of the same parent never share an origin. The UUID makes a convenient directory name:

```text
archive/<child-a-uuid>/state
archive/<child-a-uuid>/checkpoints/
archive/<child-b-uuid>/state
archive/<child-b-uuid>/checkpoints/
```

2. **Run one verification per child.** The parent-organization key can be the same in every run. The state cannot, so point the `--state` flag of `axt-verify` at the file in that child's directory.

3. **Save each checkpoint in its own branch.** `--save FILE` writes the checkpoint that a run verified, verbatim. It describes one child's log only, so never use child A's checkpoint as the starting point for child B. Copy it to storage you control, for example daily.

4. **Test an old checkpoint later.** Pass it with `--from FILE` while verifying the same child. A consistency proof must lead from the archived checkpoint's tree size to the checkpoint that the log now serves, or verification fails. That proof follows RFC 9162 (https://www.rfc-editor.org/rfc/rfc9162), which also defines the Merkle tree and the inclusion proof algorithm.

If the key that signed an archived checkpoint has since rotated out, pass the archive with `--from-trusted` in place of `--from`.